`#claude-fable-5` is the anchor that marks Claude Fable 5's entry on the system prompts overview page in the Claude Platform release notes. Appended to the page address, it gives this direct link:

```
https://platform.claude.com/docs/en/release-notes/system-prompts/overview#claude-fable-5
```

The entry at that link is for the system prompt that Claude Fable 5 uses on claude.ai and in the Claude apps. The anchor text matches the model's Claude API ID, `claude-fable-5`.